**Q: Do I have to run a reverse proxy just to get HTTPS on the MCP Inspector?**

No proxy is required. The MCP Inspector can serve its own web UI over `https` once you set two environment variables, `INSPECTOR_TLS_KEY_PATH` and `INSPECTOR_TLS_CERT_PATH`.

One thing to watch if you use MCP Apps: their sandbox is a separate listener that is advertised by default as `http://<bind host>:6275`, and an `https://` page blocks that as mixed content. Behind TLS, set `MCP_SANDBOX_FULL_ADDRESS` to the sandbox's public address. In the Docker image, the built-in `HEALTHCHECK` probes over `https` when both TLS variables are set.